**Two ceilings on `mcp_servers`: 20 and 2,048**

`mcp_servers`, the array in which a Claude Managed Agents (beta) agent declares its Model Context Protocol (MCP) servers, has a ceiling on count and a ceiling on endpoint length. A single agent can declare up to 20 servers. The `url` of each entry, meaning the endpoint of the remote server, can be up to 2,048 characters. Amazon Bedrock uses AgentCore Gateways where other platforms use server URLs.